If an MCP server matches both an allow entry and a deny entry in Claude Code, the deny entry wins and the server doesn't load. Being listed in `allowedMcpServers` can't rescue it. Three places can supply the blocking entry: managed settings, user settings and the `--settings` flag. The key that holds these entries is `deniedMcpServers`. It has no effect on in-process `type: "sdk"` servers that the launching app registers (desktop app connectors aside), since those bypass every policy check.